**Q: We process claims in Facets. I figured the anthropics/healthcare fraud-detection skill would need some special Facets connector. True?**

A: No special connector is involved. According to the skill's LOAD-CLAIMS guide, Facets, QNXT, HealthEdge/HealthRules, Epic Tapestry, Availity and Plexis all sit on a SQL database. When a user names one of these products, Claude asks for a read connection to that database and starts from the platform's known claim and line tables. In Facets these are `CMC_CLCL_CLAIM` and `CMC_CDML_CL_LINE`; in QNXT they are `claim` and `claimdetail`. If the user doesn't know the table names, Claude runs a web search for "<product> data dictionary claims tables", with the product's name filled in.